At a ski resort, the Claude-powered lift-status bot shares a repository with the code that scrapes snow reports. The engineer wants the bot's eval score improved through repeated rounds of edits, yet he fears waking up to a rewritten scraper. His workaround so far is a long chat message of scattered dos and don'ts.

Eval hill-climbing for Claude-powered apps (run the eval, read failures, change the codebase, rerun) replaces that message with a scope table, part of the plan approved before any files are touched. It has two columns, "will change" and "won't touch," so a glance shows exactly which files and knobs are in play. His version might read:

| will change | won't touch |
|---|---|
| system prompt | snow-report scraper |
| tool descriptions | eval grader |
| `effort` | choice of model |

The entries come from what he agreed was in scope earlier in planning.